Model coverage for Claude's PDF support spans all active models. Among the supported model names are `claude-fable-5-2`, `claude-mythos-5-2`, `claude-opus-5-6`, `claude-sonnet-5-6`, `claude-haiku-5-5`, `claude-haiku-4-5-20251001`, and `claude-opus-4-5-20251101`. On the file side, any standard PDF works, with the exception that it must be free of passwords and encryption.